# Command Hooks and Prompt Hooks in Claude Code Plugins

The plugin-dev toolkit in the GitHub repository anthropics/claude-plugins-official includes a hook-development skill, and one of that skill's reference files, `plugins/plugin-dev/skills/hook-development/references/migration.md`, explains how to move Claude Code plugin hooks from basic command hooks to advanced prompt-based hooks. Its stated goal is better maintainability and flexibility.

A command hook runs a shell command, typically a script. A prompt hook hands natural-language criteria to an LLM instead. Both sit in the same place in the configuration: under an event such as `"PreToolUse"`, beside a `"matcher"` such as `"Bash"`, inside a `"hooks"` array. Only the entry differs. A command entry looks like this:

```json
{"type": "command", "command": "bash validate-bash.sh"}
```

A prompt entry carries its criteria inline and needs no script file:

```json
{"type": "prompt", "prompt": "...", "timeout": 15}
```

The migration guide credits prompt hooks with four advantages. Natural language reasoning means the LLM understands context and intent. Better edge case handling means the hook adapts to unexpected scenarios. Because no bash scripting is required, prompt hooks are simpler to write and maintain. Finally, validation is more flexible, since complex logic can be handled without coding.

The guide does not ask authors to convert everything. Command hooks "still have their place" in three situations: when validation is purely mathematical or deterministic, when the hook integrates with an external tool that gives a yes/no answer (a security scanner is the example), and when a check must be very fast (under 50ms) because performance is critical and the logic is simple.